An IT technician at an architecture firm is swapping out an employee's laptop and wants to handle the Claude Desktop on third-party (3P) data himself rather than walking the employee through saving and loading a file.

He can copy the data. As an administrator, he copies the user's application-data directory and related folders from the old device to the same paths on the new device. This is available on devices that get their configuration from MDM, either directly or through a bootstrap server, or from the Enterprise Admin Console. His firm's laptops get theirs from MDM, so they qualify.

Both devices must run the same platform (macOS, Windows or Linux), and the new device needs the same OS user name and home-directory path. A copy replaces the Claude Desktop data already on the new device. It moves more data than an export and import does.